`BetaAPIKeyCreatedBy` is an object in the API keys resource of the Claude API's beta organization API, and it describes the actor that created an object. It has two fields. The `type` field gives the type of that actor and is either `"service_account"` or `"user"`. The `id` field is a string holding the actor's ID.

```
BetaAPIKeyCreatedBy object
  type: "service_account" or "user"
  id: string
```